A wedding photographer crosses out "just following up" in a drafted message to a prospective client. She dislikes the phrase and dreads deleting it again from payment reminders, inbox replies and every other draft.

Anthropic's Small Business plugin is designed so that one deletion is enough. The owner's writing style is kept in a voice profile, stored in a single shared file, `voice-profile.md`, which eleven of the plugin's skills read. The file states the purpose of sharing it: "A correction made here fixes all of them."

Once her correction is recorded in that file, it applies to `outreach-composer`, where she first saw the phrase, and equally to `invoice-chase`, `inbox-manager`, `lead-triage` and the other skills that read the profile. The standard the file sets is that an owner who strikes "just following up" once should never see it again from any skill.